**We're partway through the month and I can't tell whether we'll overshoot the budget we agreed with the client. Can PaidSync.ai's ads plugin for Claude work that out?**

That job belongs to ad-budget-pacing, one of the skills in the Google Ads and Meta Ads Skills plugin by PaidSync.ai. As its Claude marketplace listing describes it, the skill projects where ad spend will land by month end, measured against an agreed budget. Its input is a month-to-date daily spend export, which can come from Google Ads, Microsoft, Meta or LinkedIn. Beyond the projection itself, ad-budget-pacing also proposes budget moves, and PaidSync.ai says the plugin's skills ask for approval before any change.